**Q: I'm new to this and formulas lose me. Can someone walk through rank fusion with real numbers?**

Claude Academy's Building with the Claude API course has a worked example of reciprocal rank fusion (RRF), which merges ranked lists by adding 1/(k + rank) for each list. It sets k = 1 and searches for "INC-2023-Q4-011" in a vector index and a BM25 index:

| Chunk | Vector rank | BM25 rank | RRF score |
|---|---|---|---|
| Section 2 | 1 | 2 | 1/(1+1) + 1/(1+2) = 0.833 |
| Section 6 | 3 | 1 | 1/(1+3) + 1/(1+1) = 0.75 |
| Section 7 | 2 | 3 | 1/(1+2) + 1/(1+3) = 0.583 |

A higher score means more relevant, so the final order is Section 2, Section 6, Section 7. Section 2 rises to the top because it did well in both indexes.